**I thought Claude Artifacts was a single feature. Are there actually separate tools inside it?**

There are five named tools. Claude Artifacts includes Claude Design, Claude Slides, Claude Docs, Claude Dashboards, and Claude Motion. An artifact is anything Claude makes for you, such as a deck, a document, or a dashboard. Anthropic presents Artifacts as a way to make polished content by having a conversation with Claude. Once the content exists, you can steer and edit it at any time, share it, or export it. The tagline on Anthropic's Artifacts page is "Docs, decks, and dashboards that come back yours."